To start a first look at potentially blocking patents with Anthropic's claude-for-legal ip-legal plugin, a user does not need to have every detail ready. Typing the bare command is enough, and the missing information is requested afterward:

```
/ip-legal:fto-triage
```

Giving only the subject works the same way. A fuller call states the product, process or feature and the jurisdictions up front, for example `/ip-legal:fto-triage "an on-device speech recognition model for consumer wearables, US launch first"`. Either form invokes the fto-triage skill.